**How to describe your plugin when using Create with Claude**

*Okay, I picked Create with Claude and now there's a conversation waiting for me. Do I need some formal spec or special prompt format? I don't want to get it wrong.*

No spec is needed. When Claude builds a plugin for you in claude.ai or the Claude desktop app, explain the job as you would to a colleague. Cover three things: the task, when it comes up, and what a good result looks like. For example: "Every Friday I turn my meeting notes into a status update. A good one fits on a page and lists open decisions first." Claude then asks follow-up questions before assembling the plugin.